**Code review: converting UI element boxes returned by Claude**

A pull request adds a Python helper to a tool that uses the Claude API to locate UI components. Returning boxes or points for image regions is a supported use of Claude, alongside OCR, form extraction and chart parsing. The tool crops part of a screenshot, uploads the crop, and needs positions in the full screenshot.

Submitted version:

```python
PROMPT = "Return bounding box coordinates between 0 and 1000."


def to_screen(box, crop_x, crop_y):
    return box
```

**Comment 1.** The prompt requests normalized values, which Claude handles poorly. Ask explicitly for absolute pixel coordinates, and normalize afterward in Python if a caller needs that.

**Comment 2.** Cropping is a good choice, because small elements lose precision when a whole image is downscaled. A high-resolution-tier model is the alternative. However, the helper ignores the crop origin, which has to be added back.

**Comment 3.** Plain addition is correct for both axes. Claude places `(0, 0)` at the top-left, with x increasing rightward and y increasing downward.

**Comment 4.** Don't parse boxes out of prose. Define a structured outputs schema with an `[x1, y1, x2, y2]` array per element to receive JSON.

Revised version, for a crop that Claude does not resize:

```python
PROMPT = (
    "Return the bounding box of each button as [x1, y1, x2, y2] "
    "(top-left and bottom-right corners) in pixel coordinates."
)


def to_screen(box, crop_x, crop_y):
    x1, y1, x2, y2 = box
    return [x1 + crop_x, y1 + crop_y, x2 + crop_x, y2 + crop_y]
```